Marta runs trust and safety for an online marketplace. Her listing rules are a numbered document written in ordinary sentences, and an engineer has asked her to rewrite it as pseudo-code so it can be automated. She worries that any clause that resists translation will quietly vanish.

The Claude Cookbook guide "Content policy enforcement with Claude", a Python 3.10+ notebook, starts from a document like hers. Its sample policy is numbered prose clauses written for humans. Claude acts as a compiler and turns each clause into one or more machine-checkable rules over the extraction schema, the list of typed fields pulled from each piece of content. When a clause can't be reduced to the available fields, the compiler has to say so explicitly, and the clause goes into an `uncompilable` list instead of being dropped. The sample policy is synthetic and isn't compliance guidance.